**Q: A colleague told me the same Zoom App can be running twice at once for one user, once in the main window and once in a meeting. Is that true?**

Yes, your colleague is right. The Zoom Apps SDK reference in the partner-built Zoom plugin, part of Anthropic's knowledge-work-plugins repository, states that a Zoom App can have two instances running simultaneously. They are identified by running context, the value that names the Zoom client surface where an app is loaded.

The main client instance runs in `inMainClient` and is always available. The meeting instance runs in `inMeeting` and is created when the user opens the app in a meeting. To sync data between them, the two instances use `connect()` and `postMessage()`.